**How to set the review level for a repository in Claude's Code Review**

A review level is the setting that controls how thorough Claude's Code Review is. Anthropic announced the setting in the Claude changelog, under the heading "Code Review now has three review levels," and listed it for Team and Enterprise account types. According to that announcement, Owners are the ones who can make the choice.

1. Go to Code Review admin settings, which is where review levels are chosen.
2. Decide which repository the choice is for. The level is set per repository, so the decision is made one repository at a time.
3. Open the Review level menu. It shows three options: Quick, Standard (default) and Deep.
4. Select the level that the repository should use.
5. Repeat the choice for any other repository that should have a level other than the default.

The menu marks Standard as the default. Anthropic describes Standard as a balance of depth, speed and cost, which means a repository left on the default gets that balanced pass. An Owner who is content with the balance has nothing to change.

Because the setting belongs to each repository, one organization can run different levels side by side. An Owner responsible for several repositories can keep most of them on Standard and move individual ones to Quick or Deep through the same menu.